**Q: A lot of our notes just say something like "June 2020." I figured clinical-note-extract would normalize that to the first of the month so it's a proper date. Is that how it works?**

That is not how it works. The clinical-note-extract skill in Anthropic's anthropics/healthcare repository says to capture dates at the precision the note gives and never to invent a day, so "June 2020" stays `"2020-06"`. Validation follows the same principle. The `date` check takes no parameters and confirms that the extracted `value` parses as a date at the precision the note gave. A date field in the schema looks like this:

```json
"test_date": { "desc": "date the PFTs were performed", "check": {"kind": "date"} }
```